**Q: What's the skeleton of a batch entry? Do `model` and `max_tokens` go at the top level of the create call? (Python, PDFs, Claude)**

No, they go inside each entry. With the Message Batches API in the Python SDK, you call `client.messages.batches.create` and pass a `requests` list. Every item in that list has two keys: `custom_id`, a label such as "my-first-request", and `params`, an object containing `model`, `max_tokens` and `messages`.

```python
import base64
import anthropic

with open("document.pdf", "rb") as f:
    pdf_data = base64.standard_b64encode(f.read()).decode("utf-8")

client = anthropic.Anthropic()
message_batch = client.messages.batches.create(
    requests=[
        {
            "custom_id": "my-first-request",
            "params": {
                "model": "claude-opus-5-6",
                "max_tokens": 1024,
                "messages": [
                    {
                        "role": "user",
                        "content": [
                            {
                                "type": "document",
                                "source": {
                                    "type": "base64",
                                    "media_type": "application/pdf",
                                    "data": pdf_data,
                                },
                            },
                            {"type": "text", "text": "Summarize this document."},
                        ],
                    }
                ],
            },
        }
    ]
)
```